A cookbook author who drafts her recipes in VS Code asked Claude to fix the typos in a chapter. The file changed right away, with no request for confirmation. She likes the help, but she wants to see every correction before it lands, because some of her odd spellings are regional dish names.

What she saw is the default behavior. On v2.1.283 or later, conversations in the Claude Code extension for VS Code start in auto mode, a permission mode in which Claude makes the edit without asking. To approve each edit first, she switches to Manual mode. In Manual mode the same request to fix typos waits for her approval on each edit, so she can decline to approve a change to a dish name.